**Pattern: pair each model ID with its thinking-off value in Python**

Applications that call more than one Claude model through the Messages API can store the model and its `thinking` object together. Turning off thinking means asking Claude to answer without reasoning first, and the accepted value differs by model, so a lookup keeps the two from drifting apart.

```python
import anthropic

client = anthropic.Anthropic()

THINKING_OFF = {
    "claude-haiku-5-5": {"type": "disabled"},
    "claude-sonnet-5-5": {"type": "between_tools"},
}

def label_ticket(model, ticket):
    prompt = (
        "Classify this support ticket as billing, bug, or feature "
        "request. Reply with the label only: " + ticket
    )
    response = client.messages.create(
        model=model,
        max_tokens=1024,
        thinking=THINKING_OFF[model],
        messages=[{"role": "user", "content": prompt}],
    )
    return "".join(
        block.text for block in response.content if block.type == "text"
    )
```

Each dictionary entry contains `type` alone. That is a requirement: with `"disabled"` or `"between_tools"` set, the `thinking` object accepts no further field, so other thinking options must not be merged into these entries.

The function reads only blocks whose `block.type == "text"`. For this tool-free prompt, Claude Sonnet 5.5 with `"between_tools"` returns nothing but text anyway. The filter matters more in a variant that adds tools, since `"between_tools"` removes only the up-front thinking on Claude Sonnet 5.5 and progress updates still come back as thinking blocks.

Both entries are valid only when effort, the setting for faster or cheaper responses, is `high` or lower. Changing a caller from Claude Haiku 5.5 to Claude Sonnet 5.5 then needs just a new `model` argument, because the lookup changes the type along with it.